**I enabled the Slack connector for our whole org, but a teammate still can't use it in Claude Cowork. What's missing?**

Enabling a connector org-wide is only the first of three gates that connectors for Claude Cowork must pass. First, an admin enables the connector for the organization, which you've done. Second, the user's role has to include that connector. Third, each user links their own account. The exception to that last gate is when your organization has set up managed authorization through its identity provider. Check whether your teammate's role includes Slack, and then, unless you use managed authorization, have them link their Slack account.